**Undoing fixes that a Claude Code review applied**

How you undo review fixes in Claude Code depends on where the review ran. Foreground reviews change the working tree within your own turn, so `/rewind` brings the files back normally. Background reviews write outside the session's checkpoints. In that case `/rewind` covers only files Claude had edited earlier in your conversation, and anything else the review changed stays changed until you revert it with git. The edits in question come from running `/code-review --fix`.